For months, a city library's cataloguing tool appended the ID of every bulk subject-tagging job to a text file. Then a disk swap wiped the file, and the developer no longer knows which jobs were submitted to Claude.

The file was never the only record. The jobs ran through the Message Batches API, the asynchronous half-price route for Messages API requests, and that API can list batches. The Claude Java SDK exposes this as `client.messages().batches().list()`. Adding `.autoPager()` iterates over the batches across pages, which spares the developer a hand-written paging loop:

```java
client.messages().batches().list().autoPager()
    .forEach(b -> System.out.println(b.id()));
```

A recovered ID can be passed to `retrieve` for the batch's status or to `resultsStreaming` for its output. Results stay available for 29 days after a batch is created, so output from older tagging jobs can't be collected this way.